**The `%` motion in Claude Code's vim mode**

`%` is a motion in Claude Code's vim mode that jumps to the matching bracket. It was added in Claude Code 2.1.301 on October 15, 2026. The motion can be used alone, to move the cursor, or together with `d`, `c` or `y`, as in `d%`, `c%` and `y%`.